**Progress updates and the no-commentary instruction**

Progress updates are written by some Claude models and not by all of them; the Thinking documentation for the Claude API lists which ones. On those models, the notes that an agent writes between tool calls come back as thinking blocks. This affects any plan to cut latency by instructing the agent to drop commentary between tool calls. The migration notes for the target model should be read first, before that instruction is added.